**When the Claude API turns down a continuation retry**

A rejected attempt to continue streamed text doesn't use up the retry. One more request goes out, this time without the continuation form. Continuing is itself conditional: the fallback model picks up from the partial output only if the refusal permits it, so your code can't count on every handover resuming where the text stopped. Both steps happen inside the Claude SDKs' client-side refusal fallback middleware, a beta feature that resends refused requests to other models.